**Limiting which Slack channels Claude can look through**

Claude Tag may find keyword matches in a public Slack channel it never joined, just as an ordinary Slack user could, though full history stays closed to it until it is added. An admin can't disable this search outright. The opposite limit applies in channels with guests, where search doesn't work and can't be switched on. To confine searches to channels where Claude is present, an Owner changes the setting named **Channels Claude can search**.